A genealogy site's letter-transcription tool has left beta, yet its Claude Platform workspace is still called "Transcribe beta". A developer suggests retiring it and starting a fresh one with a better name.

Retiring it is unnecessary and costly. In the Claude Console, select the workspace from the list, open the three-dot **More actions** menu and choose **Edit details**. The name and the color can both be changed there and saved.

The same menu holds **Archive workspace**, which does something very different. Archiving can't be undone, and within seconds it archives every Developer API key created for that workspace, which would take the live tool offline.

Had the tool been running in the organization's default workspace, neither option would apply: the default workspace can't be renamed, archived or deleted.